**A new engineer asks where the unlink handler is**

Mara joined a team whose app offers Sign in with Claude, which is in beta and might not be suitable for production use. On her second day she went through the authentication code with Teo.

**Mara:** We store refresh tokens, but I can't find anything that receives a message when someone disconnects us.

**Teo:** No such message exists. The link between our app and a user's Claude account is recorded as a sign-in connection, and Anthropic doesn't notify us when one ends. That holds whether the user unlinked us or it ended some other way.

**Mara:** Users can cut the link without touching our app?

**Teo:** Yes, on claude.ai. They open **Settings > Account**, look under **External apps you signed in to with Claude**, and unlink us there. The refresh token stops working at once.

**Mara:** Then how do we notice?

**Teo:** The next refresh comes back with `invalid_grant`. Because we keep refresh tokens, our refresh code has to handle that error. It treats the person as signed out and sends them to sign in again with offline access, the approval that lets us keep our access. If we stored tokens on each device, we would let the user start that sign-in, since it ends their tokens on other devices.

**Mara:** Can I log each of those errors as an unlink?

**Teo:** Not reliably. Unlinking is one of two things a user can do on claude.ai that may lie behind it. Clicking **Log out of all devices** is the other. A refresh token that has expired or been replaced produces the same error as well.